**I keep seeing Tenable Hexa AI mentioned, and I can't tell what the pitch is. What does it claim to do overall?**

The Claude Marketplace listing for Tenable Hexa AI says the product orchestrates an autonomous fleet of AI agents, with two stated aims: delivering an always-on defense and driving operational ROI (return on investment). Its headline description reads, "Automate complex security workflows and transform exposure intelligence into continuous action." In other words, the agents take what is known about an organization's exposure and keep acting on it. These are the listing's own claims about the product, which is the agentic AI engine of the Tenable One Exposure Management Platform and is powered by Claude.